The lead developer of a fantasy-cricket app wants an agent to work directly on her team's repository, and she would rather avoid anything labeled beta. Her idea is to switch from `claude-opus-5-6` to an older model such as `claude-sonnet-4-6`, on the theory that the capability has graduated there.

Changing models does not change the status. GitHub access in Claude Managed Agents, which mounts a GitHub repository in a session sandbox and connects the agent to the GitHub MCP server for pull requests, is in beta on every model. Both models she named are supported, and both are in beta.

Whichever supported model she picks, the required beta header is the same:

```
managed-agents-2026-04-01
```

Beta headers give access to experimental features and new model capabilities before they become part of the standard API.